**Q: I've got my signature as a data: URI. That should work as the image location for `/pdf-viewer:sign`, shouldn't it?**

It won't. In the image annotations that the PDF Viewer plugin's `/pdf-viewer:sign` command uses, the `imageUrl` field, which says where the signature image is, accepts local file paths or HTTPS URLs. It does not accept data: URIs. A local path such as `/path/to/signature.png` is the form shown in the command's example. You have one more option as well: users can drag and drop the signature image directly onto the viewer. The plugin is part of Anthropic's GitHub repository anthropics/knowledge-work-plugins.